**Approving or denying permissions from a Claude Code hook**

To have a hook allow or deny at the permission step, write it as a command, HTTP or MCP tool hook and return the decision object from it. The event to register on is `PermissionRequest`. Prompt hooks, which have an LLM evaluate an action, can be configured there too, though they are not among the types named for returning that object. An agent hook placed on `PermissionRequest` never runs, leaving the permission flow unchanged.